**Q: Can I just point Claude Desktop on 3P at the URL of our logo?**

No, a web address is not read. The string key `deploymentLogo` (since version 5.11492.0) takes a fixed prefix followed by the file's base64 text, and line breaks are ignored:

```
data:image/png;base64,<the file's base64 text>
```

The value can be up to 32,768 characters, which is a file of about 24 KB, and the image up to 1,024 pixels a side. A picture that is not square is cropped. In Setup, you can choose an image.

The logo appears at the app's bottom left in place of the user's initials, and in announcements. Unset, there is no logo. The key is not available in the Admin Console.